The send gate is the rule in the supplier-quote-request skill, part of the Claude for Manufacturing plugin, that leaves every supplier email for the buyer to send. When the buyer says "Send them out", the skill instructs Claude to return the drafts with a plain statement such as: "Here are the three drafts. I haven't sent anything — send each from your own mailbox." Claude is told to call no send tool and to treat M365 as read-only. The words *sent*, *issued*, *went out* and *delivered* are barred for any email the buyer has not reported sending.